A front-end designer building a sideways row of search-result cards for chat has two questions. Should she add left and right arrows? And why might the first card sit slightly off the edge when the row first appears?

Both are covered by the carousel patterns that, according to the widget-templates reference of the `build-mcp-app` skill (mcp-server-dev plugin, anthropics/claude-plugins-official), tested well for MCP app widgets. Navigation chevrons can be skipped, because users know how to scroll. The misalignment can come from the CSS property `scroll-snap-type`, which the reference says can cause an initial render a few pixels off flush. Its advice is to omit that property and set `scrollLeft = 0` once the cards are rendered. With the template's rail, whose id is `rail`, that is one line:

```javascript
document.getElementById("rail").scrollLeft = 0;
```